Jonas is colorblind and has trouble telling some of Claude Code's interface colors apart on his white terminal background. His pairing partner has hand-tuned her terminal palette and wants Claude Code to stick to it.

Claude Code's `theme` setting has a built-in value for each of them. The seven built-in values are `"auto"`, which matches the terminal's light or dark background; `"dark"` and `"light"`; `"dark-daltonized"` and `"light-daltonized"`, the same themes with colorblind-friendly colors; and `"dark-ansi"` and `"light-ansi"`, which use only the terminal's ANSI color palette.

Jonas picks the light colorblind-friendly one in a settings file:

```json
{
  "theme": "light-daltonized"
}
```

His partner sets `"dark-ansi"` or `"light-ansi"`, depending on her background. Both can also make the change through **Theme** in `/config`.